Rapid7 Surface Command uses the Claude Compliance API to bring Claude Enterprise organizations, users, roles, groups, and settings into its unified asset and identity inventory. Each Claude account is correlated with data from identity providers, endpoints, and cloud sources. With that correlation, security teams can see who has access to Claude and where privileged access creates risk.